**Q: When I plan a study, I never know how much to lock down at the start and how much to leave open. Does the scientific-problem-selection skill give any rule of thumb?**

A: It does, under the name "Parameter Paradox." Fixing too many of a project's parameters makes the project brittle, and fixing too few leads to paralysis. The sweet spot, in the skill's words, is to "Fix ONE meaningful constraint." The skill, part of the Bio-Research plugin in Anthropic's knowledge-work-plugins repository, devotes Skill 4, Parameter Strategy, to deciding what to fix and what to keep flexible.